# Worked example: a server summary from one MCP request

A developer is building a Model Context Protocol (MCP) client on specification version 2026-07-28. The client has a settings screen that summarizes each connected server: what it is called, which protocol versions it supports, and whether it offers tools, resources or prompts.

**First attempt.** The developer plans to probe each server with `tools/list`, `prompts/list` and `resources/list`. That is three requests per server just to learn which kinds of features exist.

**Better approach.** The `server/discover` method was made for querying a server's supported versions, capabilities and identity ahead of any other request. A single call returns everything the summary needs. Suppose the result includes these fields:

```json
{
  "supportedVersions": ["2026-07-28"],
  "capabilities": {
    "tools": {},
    "resources": {}
  },
  "_meta": {
    "io.modelcontextprotocol/serverInfo": {
      "name": "ExampleServer",
      "version": "1.0.0"
    }
  },
  "ttlMs": 3600000,
  "cacheScope": "public"
}
```

**Filling the screen.** The heading reads "ExampleServer 1.0.0". Showing the name is an intended use of `serverInfo`, though the value is self-reported and unverified. The version row shows `2026-07-28`. The feature row comes from `capabilities`, the `DiscoverResult` field that describes what the server supports, such as tools, resources and prompts. This server lists `tools` and `resources`, so the screen shows those two.

**Reopening the screen.** `server/discover` supports caching, and this result carries `"ttlMs": 3600000` and `"cacheScope": "public"`, the values used in the specification's example response. The developer can take that support into account when deciding whether the screen needs a new request each time it opens.